A university lab's administrator has collected a mixed bag to bring into Claude: one skill for formatting citations, a zipped plugin from a postdoc, and a GitLab repository of plugins. He is an Owner of the lab's Claude Team organization, and his **Organization settings** has a **Plugins & skills** page.

On Team and Enterprise plans, that page's **Add** menu handles each case:

* **Upload a skill** or **Create a skill**: one skill for the organization
* **Upload a plugin**: a plugin zip
* **Create a plugin**: a plugin written in the browser
* **Sync from GitHub** or **Sync from GitLab**: a plugin marketplace repository that contains the organization's plugins
* **Add marketplace**: another source of plugins, such as one of Anthropic's catalogs

He picks **Upload a skill**, **Upload a plugin**, and **Sync from GitLab** in turn, then sets availability on the **Inventory** tab.